**Confirming a Claude Code policy file before a fleet rollout**

Before copying `managed-settings.json` to every developer's machine, an administrator should prove on a single machine that Claude Code picked it up. The evidence to look for is this line of output:

```text
Setting sources: Enterprise managed settings (file)
```

Seeing it means the managed file applies and the wider rollout can go ahead. The command that prints it is `/status`, typed within a Claude Code session in a terminal.